`user` on each chat returned by the Claude Compliance API List chats endpoint (`GET /v1/compliance/apps/chats`) identifies the person who created the chat. It is an object with two string fields, `id` and `email_address`:

```json
"user": {
  "id": "user_xyz456",
  "email_address": "user@example.com"
}
```

The value is null when the API key is restricted to one organization and the creator is no longer a member of it.